**Q: Is it fine to cache the reply mode that my service last wrote to a Claude Tag channel and treat it as current?**

Don't rely on that cache. Your service isn't the only writer of `reply_mode`, the setting for how Claude takes part in a Slack channel. When a person chooses a mode in Slack or in claude.ai, that choice replaces the one you stored through the Claude Tag API (beta, available to Claude Enterprise organizations only).

Turning on Claude Tag read-only mode doesn't close this path: a person's choice replaces the stored reply mode there as well. Suppose you store `{"type": "automatic"}` and a teammate later picks **Only when @-mentioned**. The channel then holds `mention_only`. Read the channel again whenever you need the current value.